The Waybill.ge plugin for Claude names three banks in its Claude marketplace listing: Bank of Georgia, TBC Bank and ProCredit Bank. Users can ask Claude about their accounts at these banks in plain language, and the questions are read-only. Bank accounts are one part of the plugin's wider role of connecting Claude to a company's financial systems in Georgia.